After a meetup talk about the agent inside his bird-watching app, a developer gets an audience question he can't answer: does the part that holds tool calls for approval have a different HIPAA status from the rest of the product? He promises to post the answer with his slides.

That part is permission policies, a beta feature of Claude Managed Agents that controls which agent, MCP and custom tool calls can run. Its status matches everything around it. Managed Agents is not eligible for HIPAA, and this applies to all of its sub-features, permission policies among them. The choice of `auto`, `always_ask` or `always_allow` makes no difference. For his follow-up note, the applicable endpoints are `/v1/agents`, `/v1/sessions` and `/v1/environments`.